Two plain structs already exist in a food-truck manager's Rust codebase: one describes a city forecast lookup, the other a customer's purchase. The developer wants Claude to fill in both and needs to know what to put above each struct and in Cargo.

One command brings in the dependencies used by the examples of the Anthropic Rust SDK (beta):

```bash
cargo add anthropic schemars serde --features anthropic/schemars,serde/derive
```

Those examples give the same pair of derives to tool input types, passed to `Tool::for_type::<T>()`, and to structured output types, passed to `parse::<T>()`:

```rust
#[derive(serde::Deserialize, schemars::JsonSchema)]
struct GetWeather {
    /// The city to look up
    city: String,
}

#[derive(serde::Deserialize, schemars::JsonSchema)]
struct Order {
    product: String,
    /// Unit price in dollars
    price: f64,
}
```

`GetWeather` then defines a tool that Claude can call, and `Order` defines the shape of the JSON that Claude replies with.